**Zoom RTMS audio settings in the Zoom plugin's full example config: which values?**

The complete `mediaParams` example in the partner-built Zoom plugin, found in Anthropic's knowledge-work-plugins repository, asks for 16kHz mono PCM as one mixed stream:

```javascript
audio: {
  content_type: 1,  // RTP
  sample_rate: 1,   // 16kHz
  channel: 1,       // Mono
  codec: 1,         // L16 (PCM)
  data_opt: 1,      // Mixed stream
  send_rate: 20
},
```

Five of the six fields are numeric codes set to 1. A `content_type` of 1 means RTP, a `sample_rate` of 1 means 16kHz, a `channel` of 1 means mono, a `codec` of 1 means L16 (PCM), and a `data_opt` of 1 selects the mixed stream of all participants. Only `send_rate` differs: its value of 20 stands for 20ms intervals, which is the recommended rate.